Fatima is writing a Windows app for remote piano lessons. Her plan is to start showing each student's camera picture at the moment her code hears that the student has entered, and she asks a colleague whether that is the right moment.

It is not. In the Zoom Video SDK for Windows, an app should subscribe to a user's video in `onUserVideoStatusChanged`, not in `onUserJoin`. Both are callbacks on `IZoomVideoSDKDelegate`, the interface that receives SDK events, and they have different jobs. The Zoom plugin's delegate methods reference describes `onUserJoin` as "Track new users (but don't subscribe video here!)".

```cpp
void onUserJoin(IZoomVideoSDKUserHelper* helper,
                IVideoSDKVector<IZoomVideoSDKUser*>* userList) override {
    // Called when users join session
}

void onUserVideoStatusChanged(IZoomVideoSDKVideoHelper* helper,
                              IVideoSDKVector<IZoomVideoSDKUser*>* userList) override {
    // IMPORTANT: Subscribe to video here, not in onUserJoin
}
```

Fatima keeps `onUserJoin` for recording who has arrived and moves her video subscription code into `onUserVideoStatusChanged`.